`inference_geo` takes two values that affect price on Claude Platform on AWS, for Claude 4.6 and later models. With `inference_geo: "global"`, which is the default, billing follows standard pricing. With `inference_geo: "us"`, the setting for US-only inference, a 1.1x multiplier applies. As an illustration, usage that comes to $30 under the default value comes to $33 once the value is `"us"`.